`tool_choice` of type `any` or `tool` is removed from the on-demand compaction request (beta `compact-2026-09-04`) that a Claude SDK tool runner builds, together with `stop_sequences` and `output_config.format`. The API rejects these output controls on a summarization call, where they would do nothing. The runner sends them again on later requests. Should one of them cause a 400 error on the compaction request, upgrade to the latest version of your SDK.